# Troubleshooting: no thinking budget setting in Claude Managed Agents

**Symptom.** A developer who controls reasoning on the Messages API with `thinking={"type": "enabled", "budget_tokens": 10000}` moves the workload to Managed Agents and cannot find a way to carry the budget over.

**Cause.** Extended thinking, the legacy mode in which the developer picks a token budget for Claude's reasoning, is not available in Managed Agents. A `budget_tokens` value of your own choosing can be set only on the Messages API, and there only on select models.

**What happens instead.** Managed Agents picks the thinking mode according to the agent's model:

- With a Claude 4.5 model, Managed Agents switches on manual thinking itself. The budget is fixed, and you cannot raise or lower it.
- With a model newer than Claude 4.5, Managed Agents uses adaptive thinking, so there is no manual budget to adjust.

**Fix.** Drop the budget from the agent design. In Managed Agents, the setting to use in its place is effort, which you set on the agent's model.

**If a specific budget is a hard requirement.** Keep that part of the workload on the Messages API and choose a model that has extended thinking there. On the Claude API, the models marked available are Claude Opus 4.5, Claude Haiku 4.5 and Claude Mythos Preview. The budget must be at least 1,024 tokens and less than `max_tokens`. It is a target and not a cap, so only `max_tokens` puts a hard limit on the request.